**Is writing `"allowed_callers": ["direct"]` any different from leaving the field off?**

They mean the same thing. In a Claude API tool definition, `["direct"]` is the default when `allowed_callers` is omitted, and it guides Claude to call the tool directly, as in traditional tool use. The contrasting value is `["code_execution_20260120"]`, which guides Claude to call the tool only from within code execution. That second mode is programmatic tool calling, and it requires the code execution tool at `code_execution_20260120` or later and a supported model such as `claude-opus-5-6`.

Notice the word "guides." On supported models Claude is strongly steered to respect the setting, but the field is not a hard API-level block on direct calls, so a tool marked for code execution can still arrive as a direct `tool_use`.